**Speeding up one Slack thread**

During an outage, a support lead is working with Claude in a Slack thread. She wants that thread on the faster setting for now and back to normal afterwards.

The Claude Code 2.1.290 changelog added fast mode in Slack to Claude Tag. To turn it on, she mentions Claude with `!fast`. That switches the thread to fast mode and moves it to Opus if needed. To switch back, she mentions Claude with `!fast off`.

```
!fast
!fast off
```

She can check the current state by reading Claude's replies, which show (fast) while the mode is on. The command acts on a thread, so she sends it in the thread where the outage is being handled, and she should expect that the thread may move to Opus when she does.